**Three agents, 200 different skills each, one session. Within limits?**

No. Claude Managed Agents (beta) allows at most 500 skills per session, and the count runs across all agents in that session, not separately for each agent. Three lists of 200 distinct skills add up to 600, which exceeds the cap, even though every individual list is well under 500.

Skills (reusable, filesystem-based packages of expertise) are counted once across the session's agents. The number to track is therefore the session-wide total. When you plan a session with several agents, combine their skill lists and check that total against 500, rather than checking each agent alone.